A hobbyist prototyping a documentation generator is tired of approving each helper agent's tool calls by hand during test runs, and wants the app to say yes to whatever is pending.

With Claude Managed Agents (beta, header `managed-agents-2026-04-01`), a waiting subagent's idle event lists pending IDs in `stop_reason.event_ids`. This Python loop goes inside the event loop of the tool confirmation handler, with `stop` holding that stop reason, and allows each listed call:

```python
for event_id in stop.event_ids:
    client.beta.sessions.events.send(
        session.id,
        events=[
            {
                "type": "user.tool_confirmation",
                "tool_use_id": event_id,
                "result": "allow",
            }
        ],
    )
```

Use it only in a session that has no custom tools and doesn't run in a self-hosted sandbox. It can also return a 400 error if a listed call's event hasn't yet reached the primary (session-level) stream. Answering each call whose `evaluated_permission` is `ask` when its own event arrives avoids that.